**Confirming that Anthropic can reach MCP servers through a tunnel**

To prove that a Helm installation of a Claude Platform MCP tunnel (research preview) works along the whole path, send traffic from Anthropic's side. Either a Messages API request or a Managed Agent session can do this. Build the address from three parts: a route key taken from the chart's `gateway.config.routes` value, the tunnel's domain, and the path where the upstream MCP server answers. A deployment using the sample server, routed under `echo` and serving at `/mcp`, is tested at `https://echo.<your-tunnel-domain>/mcp`. The general pattern is:

```
https://<route>.<your-tunnel-domain>/<path>
```